A comic book release tracker written in TypeScript has a site check that ends in `return false` for unlisted publishers. The developer wants Claude to be stopped and told the reason.

In the Claude SDK browser toolset (beta, Python and TypeScript), a URL policy doesn't signal its verdict with a boolean. It returns nothing to allow the URL. To refuse, it throws `ToolError` in TypeScript, or raises it in Python. Claude reads the error's message, and the `navigate` method of your driver (your browser-control class) doesn't run.

```typescript
import { type BetaURLContext, ToolError } from "@anthropic-ai/sdk/helpers/beta/toolsets";

function urlPolicy(ctx: BetaURLContext, url: string): void {
  if (!isAllowed(url)) {
    throw new ToolError(`blocked: ${url} is not on an allowed host`);
  }
}
```

Here `isAllowed` is the tracker's own boolean check. Any path through the policy that finishes without throwing lets the URL through.